**Legacy ZDR organizations: before picking an EFS bucket on Google Cloud**

Legacy Zero Data Retention (ZDR) adds two steps for organizations setting up Enterprise Frontier Safeguards (EFS, beta) on Claude Models on Google Cloud (Anthropic managed). Talk to your Anthropic account team before you select or attach a Cloud Storage bucket, because Sealed Safety Data might go to Anthropic-managed storage at first. Then, if you work in the Claude Console, use a new workspace, and choose the **Enterprise Frontier Safeguards** card and your bucket while creating it.